**A fixed number of calls at a gentle pace**

Oliver administers a shared test environment. A colleague may exercise the `search` tool on its Model Context Protocol (MCP) server, but Oliver wants a known total of 500 calls and no more than 50 started in any second, so that other teams can keep working.

Load testing in the MCP Inspector CLI expresses both limits:

```bash
mcp-inspector --cli <server> --method tools/call --tool-name search \
  --tool-arg query=mcp --load --load-requests 500 --load-rate 50
```

`--load-requests 500` stops the run after 500 calls have been started, so it makes exactly that many. `--load-rate 50` starts at most 50 calls per second across all workers, spaced evenly. Without that flag the rate is unlimited. No duration applies here, because the 10-second default for `--load-duration` holds only when `--load-requests` is not set.